**Q: If I use SEO Optimize Listing for Etsy, it only handles one listing at a time, right? And does it change things without asking?**

No on the first point. SEO Optimize Listing for Etsy, a plugin in the Claude marketplace, can work on a single Etsy listing or on a whole group of them. Its marketplace listing puts it this way: "Do one listing or a whole group."

On the second point, the same listing says the seller stays in control of edits: "You approve every change." According to that description, each proposed change to a title, tag set, description, category or attribute needs your approval, whether you are working on one listing or many.